**Where the reasoning lives when the text is blank**

A response from Claude Mythos 5.2, or another model with preserved thinking, can include a thinking block that shows no text. Nothing is missing, since the encrypted reasoning is kept in the block's `signature`. A stream parser, serializer, or filter that alters the turn can break the exact replay the Claude API expects. Apart from turns holding a `fallback` block, which follow their own rule, the application sends back every block of the `content` array in sequence.